`mid-conversation-output-config-2026-07-01` is the beta behind per-message `effort`, where a system message carries `output_config` to set Claude's effort. It is offered on the Claude API, Claude Platform on AWS, Amazon Bedrock, Google Cloud Vertex AI and Microsoft Foundry. On the Claude API and Vertex AI, any organization that sends the header can use it. Ten models support it: Claude Fable 5.2 and 5.1, Mythos 5.2 and 5.1, Opus 5, 5.5 and 5.6, Sonnet 5.5 and 5.6, and Haiku 5.5. Some platforms support fewer of them.